When "Brand Guidelines v1.0" turns up although v3.2 exists, or a file sits in an "Archive" or "Deprecated" folder, it should be flagged for review and not relied on. The same treatment applies to materials predating a rebrand, documents marked as deprecated, and content that has gone more than 2 years without an update. These superseded items receive a trust weight of just 0.1. Tribe AI's Brand Voice plugin, in the source ranking of its discover-brand skill, files them under the category STALE.